A high school swimming coach has seasons of race times and no interest in balance sheets. A friend suggested a finance-oriented chat app for charting them, and he doubts that it fits his data.

The README of the Claude Financial Data Analyst, a quickstart in Anthropic's claude-quickstarts repository, says that the app is primarily designed for financial analysis but can be adapted for other uses. Sports performance tracking is one it names: uploading athlete performance data, generating visualizations of key metrics, and analyzing trends and patterns in team statistics. That describes the coach's goal closely.

Four other adaptations appear in the same list. They are environmental data analysis, social media analytics, educational progress tracking, and health and fitness monitoring, which processes personal health data from wearables to chart metrics like steps, heart rate and sleep patterns.